Marek wrote a small word game as a Claude Code mod. The scoring rules are ordinary functions that take a guess and return points. To check them, he has been copying the functions into a scratch folder and trying inputs there, and the copies keep drifting from the real code.

The copying isn't needed. A test file run by `claude plugin test` can import the mod's own files as well as sibling `.ts` helpers. That lets Marek unit test plain functions, such as his game's rules, without the `claude-code/testing` kit, the library used to fire events through a mod's hooks.

He saves a file whose name ends in `.test.ts` anywhere in the plugin directory and imports the real scoring file from it. The file still needs at least one `test()`, or the run fails with `declares no test(): nothing ran`.